**SPIRE token expiry: which setting controls it, and what's the ceiling for the Claude API?**

The setting is `default_jwt_svid_ttl` in SPIRE Server's `server.conf`. It defines the default lifetime of a JWT-SVID, the signed identity token a workload presents to Anthropic, and SPIRE's built-in value is 5 minutes:

```text
server {
    default_jwt_svid_ttl = "5m"
    # ...
}
```

An individual registration entry can override that default. The ceiling comes from the federation issuer you registered for Workload Identity Federation: its configured maximum token lifetime, which is 1 hour by default. Keep the server default and every per-entry override at or below that maximum, because Anthropic's token-exchange endpoint rejects a token whose lifetime is longer.